Time to first token (TTFT) does not wait for readable text. On a Claude API request, the clock runs from the moment the request is sent until the response starts, and a token of any kind counts as that start. If the first token is part of the model's thinking, the TTFT measurement ends there. The wait for the first text or tool call is a separate measure, called time to first visible output.